`max_tokens` on the advisor tool definition is the direct cap on what the advisor model writes. The advisor tool, in beta on the Claude API, runs that model as a sub-inference when the executor model asks for guidance. Two other limits do not reach it: the request's top-level `max_tokens` governs executor output only, and a task budget applied to the executor is not drawn down by advisor tokens. The tool-level cap belongs to the Messages API. In Managed Agents, where the advisor is set in the agent's `multiagent` block, there is no `max_tokens` option for it.